**Hand off to Claude Code** is an item in a design's menu in Claude Desktop on third-party (3P). Clicking it opens the **Code** tab with a prompt that asks Claude to build the design. It is available where users have Code sessions on the computer. Separately, version 20.10192.0 or later lets users send a design to some other apps. Slide decks have neither option.